**The built-in `claude-api` skill's context cost**

`claude-api` is a skill built into Claude Code, Anthropic's agentic coding tool, and it comes with reference docs. Loading it became much cheaper in context as of version 2.1.234, when the cost fell from ~200k+ tokens to ~25k. According to the changelog, the reduction came from loading the skill's reference docs on demand.